**An annotated policy: workspace isolation on Claude Platform on AWS, statement by statement**

This IAM policy restricts a role to one customer's workspace.

```json
{
  "Version": "2012-10-17",
  "Statement": [
    {
      "Effect": "Allow",
      "Action": "aws-external-anthropic:*",
      "Resource": "arn:aws:aws-external-anthropic:us-west-2:123456789012:workspace/wrkspc_01AbCdEf23GhIj"
    },
    {
      "Effect": "Allow",
      "Action": "aws-external-anthropic:CallWithBearerToken",
      "Resource": "*"
    }
  ]
}
```

**Statement 1, `Action`.** The wildcard matches every action in the service namespace, so the limiting is done by the next field.

**Statement 1, `Resource`.** The ARN names a region, an account ID and the tagged workspace ID. Account-scoped actions do not survive this constraint. The encryption key actions and the account-scoped telemetry destination actions are among those removed. Some related work remains possible: `UpdateWorkspace` lets the role attach a key that is already registered to its own workspace, and a role that knows a telemetry destination's ID can add its workspace to the destination or take it off.

**Statement 2.** `CallWithBearerToken` permits authentication with an API key. It does not bind to a workspace ARN, so statement 1 cannot supply it and it needs `"*"` as its resource. Delete this statement for a role that uses only AWS SigV4 signing.

**The deliberate omission.** Opening the Claude Console takes `AssumeConsole`. It also does not bind to a workspace ARN, so statement 1 does not grant it, and no other statement does. Leave it that way, since a role limited to one workspace should not hold the action. Principals that do need the console get it from `AnthropicFullAccess`, from `AnthropicLimitedAccess` under a condition, or from a custom policy granting `aws-external-anthropic:AssumeConsole`.